The Claude Platform on AWS service page in the AWS Console is where signup happens, and it also starts the private offer flow. At signup, the AWS Console looks up any private offer associated with your account and prompts you to accept it in AWS Marketplace. Your Anthropic account representative is the contact for the terms of a private offer. Usage incurred before the offer is accepted cannot have discounts applied to it retroactively.